**One bad entry rejects the whole Claude for Government request**

A single invalid entry in a proxy's tenant allowlist, such as a UUID written in uppercase or mixed case, is enough for Claude for Government to reject a request. The same happens when the proxy sends the allowlist header with nothing in it, or with nothing but whitespace or commas. Tenant IDs take the form `umb_` (optional) plus a lowercase UUID with dashes. In each of these cases the `Anthropic-Allowed-Tenant-Ids` header counts as malformed, and the response is HTTP 400 with the error code `tenant_restriction_header_invalid`.